A user's chat history, memory, and projects can sit on their own computer while the content Claude works with still leaves the device. The prompts, the responses, any files, and the outputs of tools pass to the inference provider that the organization configured for running the models. This split between on-device storage and provider-side inference is how Claude Desktop on a third-party provider (Claude Desktop on 3P) handles data, in contrast to Claude Enterprise, where Anthropic stores conversation history.